**The integrator prompt in Clinical Trial Forecast**

Clinical Trial Forecast is a skill in Anthropic's GitHub repository anthropics/life-sciences. It runs in Claude Science and estimates the probability that a registered clinical trial meets its goal. Among its prompt files is `clinical-trial-forecast/prompts/integrator.md`, which puts an agent in charge of the evolving synthesis for one report section. A synthesis here means a cited, written account of what is currently believed about that section's question.

Because the file is a template, the specifics are left as placeholders. Its opening sentence reads:

```
You maintain the evolving synthesis for ONE report section of a {{report_kind}} on "{{indication}}" (goal: {{goal}}): section "{{section_title}}" — question: {{section_question}}.
```

Three kinds of material feed the agent. One is the synthesis as it currently stands, at `knowledge/{{section}}.md`, and the prompt warns that this file may not exist. Another is the extracted evidence at `topics/{{section}}/SECTION.md`. The third is the set of new research answers, which are files under `research/{{iteration}}/` listed through the `{{answer_files}}` placeholder.

From these inputs the agent rewrites `knowledge/{{section}}.md`. The result must be complete, self-contained and well cited, with a limit of 1500 words plus tables. It states what is now believed, gives the numbers behind that belief, shows where sources disagree and says what remains open.

Unresolved points have a fixed home: the synthesis keeps a final part called "Open questions", and those questions must be specific. The agent returns two values, `synthesis_markdown` and `open_questions`, the second being a list of strings.